The `path` of a plugin entry in the Claude Agent SDK must point to the plugin root directory. The root is the parent of `skills/`, `agents/`, `hooks/`, `commands/`, or `.claude-plugin/`, not one of those folders itself. If a plugin fails to load, verify this value. For a plugin whose skills sit in `my-plugin/skills/`, the TypeScript entry names `my-plugin`:

```typescript
plugins: [{ type: "local", path: "./my-plugin" }]
```